A translator who runs a three-person agency has linked her bookkeeping app and is puzzled that closing the month still calls for files exported by hand.

With Zoho Books, that is expected. The month-end-prep skill in Anthropic's small-business plugin treats Zoho Books as a ledger of record with a document register made of invoices, expenses and purchase orders. It also reads bank balances with an uncategorised count, and that count is the attention signal, the sign that items need review. Zoho Books has no report or bank-feed endpoints here, so the profit and loss statement (P&L) and the payout match come from exports. Even when Zoho Books is connected, the skill asks for the Profit and Loss export and a bank statement, while the register and the uncategorised count come from the connector. The mapping is in `reference/zoho-books-reconcile.md`.